`form_input` is the browser tool in Anthropic's beta Messages API that sets the value of a form element. It covers input, textarea, select and checkbox elements. The kind of value depends on the element: a checkbox takes a boolean, and a select takes either an option value or the option's text. The block type is `BetaBrowserFormInputToolUseBlock`, with `name: "form_input"` and `toolset_name: "browser"`.